Programmatic Tool Calling (PTC) and the Code Execution tool are separate entries among the tools of Claude Platform. PTC lets tools be invoked from code, under a script execution model, and it has its own setup and guidance on when it pays. The Code Execution tool is where file upload and container reuse are covered, together with setup and response handling.